Shipping production applications without ever having written code, earning revenue ahead of growing headcount, and building tools that automate the most tedious workflows were three things founders were doing in 2026, according to Anthropic. The company cited them to illustrate its claim that AI is reshaping how startups get built. The claim opens the article of May 14, 2026 that introduced "The founder's playbook."